**Q: Which metrics does Adspirer Social Ads report on? And does it do anything at the funnel level?**

Adspirer Social Ads, the Claude marketplace agent for Meta Ads and TikTok Ads, provides cross-platform reporting on seven measures: ROAS (return on ad spend), CPA (cost per acquisition), CPM (cost per thousand impressions), CPC (cost per click), CTR (click-through rate), frequency and spend. Funnel work is included as well. The agent offers conversion-funnel analysis that runs from impression to purchase, which its listing groups with the reporting under the label "Deep analytics and funnel diagnostics."